**Worked example: a developer's first session with `ant` on a self-hosted Claude Managed Agents server**

Priya's team runs a self-hosted Claude Managed Agents server at `https://cma.example.com`. Her administrator has already enabled terminal login, which lets developers authenticate through the team's identity provider and use the `ant` CLI as themselves.

She changes to the top of the extracted archive and starts the login:

```bash
./cma-server-admin login https://cma.example.com
```

The address is acceptable because it begins with `https://`. Plain `http://` would have been allowed only for `localhost`, `127.0.0.1`, or `::1`. A browser opens on the provider's sign-in page, and after that the command writes a profile for the `ant` CLI with the name `cma-server`. If she wanted to see which flags `login` offers, she would add `-h` to it.

Next, Priya sets one terminal aside for this server and exports the same URL that she gave to `login`:

```bash
export ANTHROPIC_BASE_URL=https://cma.example.com
```

When she opens a new terminal for the server the next morning, she runs that export again, since each new terminal needs it.

Two kinds of `ant` commands then behave differently. The `ant beta:worker` commands disregard `--profile`, and they reach her server because the variable is set. For any other `ant` command, she passes `--profile cma-server` to use the login profile. She doesn't count on an activated profile to choose the destination, because those other commands stop using the active profile after `ant auth logout`.

Some time later her token expires. She repeats the `./cma-server-admin login` command to get a new one. Her administrator could have the `ant` CLI renew the token instead by adding `offline_access` to `login_scopes`, the scope list in the identity provider's entry in the server's settings file.